**Worked example: listing the levels behind a workspace's instructions**

An administrator wants to see which settings levels add text to the `instructions` setting in one Slack workspace that uses Claude Tag. The Anthropic Terraform provider, in public beta, exposes this through `anthropic_beta_claude_tag_slack_workspaces`:

```hcl
data "anthropic_beta_claude_tag_slack_workspaces" "one" {
  slack_workspace_id = "T0123ABCD"
  include_inherited  = true
}

output "instruction_levels" {
  value = data.anthropic_beta_claude_tag_slack_workspaces.one.items[0].sources.instructions
}
```

The `slack_workspace_id` argument takes Slack's identifier for the workspace. The index `[0]` assumes that the workspace is set up, since nothing is returned otherwise. With `include_inherited` set to `true`, the organization's Slack defaults are taken into account.

The output is a list, because `items.sources.instructions` holds every settings level that contributes text, broadest first, in the order the text is joined. It is empty when no level contributes. Each element has six read-only nested attributes, the same six found on `items.sources.guest_policy`: `default`, `slack_channel`, `slack_default`, `slack_grid_channel`, `slack_parent_channel` and `slack_workspace`.

Reading an element depends on the level. Neither `default` nor `slack_default` has nested fields in the schema, here or under `guest_policy`, while the channel, Grid channel, parent channel and workspace levels each supply an identifier.

Both `slack_channel` and `slack_parent_channel` contain one read-only string named `slack_channel_id`, and both values start with `slch_`. In `slack_channel` it identifies the channel; in `slack_parent_channel` it identifies the parent channel. The channel level looks the same under `guest_policy`, and the parent channel level looks the same under `guest_policy` and `environment_id`.